Price labels for a market stall or a shop, stickers for tracking inventory or assets, and numbered labels are all cases of one need: a barcode, a QR code or a sheet of barcode labels that has to be printed. In Claude, the component intended for those requests is barcode-generator, which comes as part of the Barcode Generator plugin listed on the Claude marketplace.